A company that wants Claude to follow common guidance for all of its members, across their conversations, their Claude Cowork tasks and Code, can have an owner of the organization set that guidance. This option exists on Team and Enterprise plans and is called Organization instructions. Members still have their own instructions, because the org-wide guidance applies together with whatever standing rules each person has written for Claude.